Two sister companies, a florist network and a gift-basket shop, compare their Argo CD notes for connecting Claude to internal tools. The florist did nothing after the first sync, the basket shop changed a value, and each suspects the other of a mistake.

Both can be right, since later syncs of a Claude Enterprise MCP tunnel stack depend on who creates the certificates. The florist used a setup token. Once the stack's setup component has succeeded one time, it makes no further API call, and later syncs work with no token. The basket shop brought its own certificate authority (CA). In that case, the first sync is followed by setting `setup.skip: true` in the chart values and syncing again, which keeps the setup component out of later full syncs.